**Decision guide: two ways to stream with the Anthropic Python SDK**

Streaming delivers a Claude response as a sequence of events over Server-Sent Events (SSE). The Python SDK exposes it in two forms, and the choice depends on what your code needs to have at the end.

**Choose `client.messages.create(..., stream=True)` when the events are enough.** It hands back an iterable of events and nothing else. No final message object is assembled along the way, which makes it the lower-memory option.

```python
from anthropic import Anthropic

client = Anthropic()

stream = client.messages.create(
    max_tokens=1024,
    messages=[{"role": "user", "content": "Hello, Claude"}],
    model="claude-opus-5-6",
    stream=True,
)
for event in stream:
    print(event.type)
```

With `AsyncAnthropic` the interface is identical: await the `create` call, then iterate with `async for event in stream`.

**Choose `client.messages.stream(...)` when you want the text or the finished message.** This helper is a context manager that adds accumulation and SDK-specific events.

```python
import asyncio
from anthropic import AsyncAnthropic

client = AsyncAnthropic()


async def main() -> None:
    async with client.messages.stream(
        max_tokens=1024,
        messages=[{"role": "user", "content": "Say hello there!"}],
        model="claude-opus-5-6",
    ) as stream:
        async for text in stream.text_stream:
            print(text, end="", flush=True)
        print()

        message = await stream.get_final_message()
        print(message.to_json())


asyncio.run(main())
```

Here `text_stream` yields text to print as it comes, `get_final_message()` returns the complete message, and `to_json()` serializes it. A chat display that also saves each finished reply fits the helper, while a tool that only logs event types fits `stream=True`.